`client.beta.messages.toolRunner()` is the beta tool runner in the Claude TypeScript SDK (`@anthropic-ai/sdk`), a helper that executes the tools Claude calls. Setting `stream: true` makes it stream each turn's events as well. It takes a model, a token limit, a list of tools and the starting messages.

```typescript
import Anthropic from "@anthropic-ai/sdk";

const client = new Anthropic();

// getWeather is a tool defined with betaZodTool
let runner = client.beta.messages.toolRunner({
  model: "claude-opus-5-6",
  max_tokens: 64000,
  tools: [getWeather],
  messages: [
    { role: "user", content: "What's the weather in Paris and London?" },
  ],
  stream: true,
});
```